**An accepted compaction block doesn't prove the thinking held**

The Claude API keeps accepting a compaction block even after a condition for kept thinking has been violated. The casualty is the thinking in the turns after the block, and it fails the first time a later request includes it. Trouble can come sooner: on `claude-sonnet-5-6` and other preserved-thinking models, the compaction request (beta header `compact-2026-09-04`) has its own thinking blocks put through the prefix check, so altered `tools`, a new `system` or a rewritten message can fail there. What happens on a mismatch is determined by `prefix_mismatch_behavior`.